**Q: What are a few fast smoke tests for a Zoom Video SDK Flutter build?**

The Zoom plugin's Video SDK Flutter 5-Minute Preflight Runbook, in the anthropics/knowledge-work-plugins repository, lists three, which it calls quick probes:

- Token issuance and the join flow succeed once end-to-end.
- Audio/video publish-subscribe operations complete with the expected callbacks.
- Leave/rejoin works without leaked listener or stream state.

The first probe exercises the backend-generated session token and the join. The second confirms that publishing and subscribing to media produce the callbacks you expect. The third checks that nothing is left over after a user leaves and returns. Like the rest of the runbook, the probes are meant to be run before deep debugging.